**The Tenant Restrictions proxy rule**

The proxy rule for Tenant Restrictions, Claude's network-level access control for Enterprise plans and Console organizations, injects the allowlist header into Claude traffic on four domains. TLS inspection is required. The header value is the comma-delimited list of allowed organization UUIDs.

```
Rule: Claude Tenant Restriction
Application: claude.ai, api.anthropic.com, claude.com, anthropic.com
Action: Inject Header
Header Name: anthropic-allowed-org-ids
Header Value:
TLS Inspection: Required
```